**Q: I write LinkedIn posts every week and I'm curious what Claude would actually do for me once Taplio is hooked up. Is it just a writing helper, or more than that?**

It covers more than writing. According to Taplio's listing on the Claude marketplace, Claude does five things with Taplio's tools. It researches posts that are performing in your niche. It writes drafts that sound like you, drawing on your profile and preferences. It attaches your images or video, and it queues posts for your best times. Finally, it reads your analytics back as plain answers "instead of another dashboard to decode." These descriptions are Taplio's own. Taplio adds that nothing reaches LinkedIn until you grant Claude permission to schedule or publish.